Choosing what a new key can read became part of creating keys in the Claude for Government tenant portal with release 2026.12.16.1. The page involved had been called **Compliance API keys**. Wherever tenant usage keys (beta keys for reading usage and estimated cost via the Analytics API) are available, that page took the name **Admin API keys**.